`--allow-dangerously-skip-permissions` is one of the Claude Code launch flags that carries through when a session is moved to the background. Its effect there is limited: the `bypassPermissions` permission mode stays reachable in the backgrounded session, and nothing new is granted. Using that mode still requires that your acceptance of the bypass disclaimer is on record. A backgrounded session is a conversation that keeps running with no terminal attached and appears in agent view, the research-preview screen opened with `claude agents`.